**The `plugins` block of the Kotlin MCP client build**

The `plugins` block in `build.gradle.kts` applies three Gradle plugins for the Kotlin client in the Model Context Protocol (MCP) "Build an MCP client" tutorial: `kotlin("jvm")` at version 2.3.20, `com.gradleup.shadow` at version 8.3.9, and `application`. A separate `application` block sets the main class to `MainKt`.

```kotlin
plugins {
    kotlin("jvm") version "2.3.20"
    id("com.gradleup.shadow") version "8.3.9"
    application
}

application {
    mainClass.set("MainKt")
}
```

Running `./gradlew build` afterwards verifies that everything is set up correctly.